**Last month's messages keep last month's expiry**

A winery group raises its Claude conversation retention from 90 days to two years. Its developer considers pausing the export of Claude Code transcripts, reasoning that everything now stays available much longer.

For Compliance API local sessions (Claude Enterprise sessions on users' machines), a change to the custom conversation retention period works in two separate ways. What the endpoints return follows the current setting: as soon as it changes, they stop returning activity older than the current period. What is stored follows the setting at capture: each message is kept for the period that was in effect when it was captured.

Messages captured last month were captured under the 90-day period and are stored for 90 days. Messages captured after the change get two years. Content that has already expired is not restored by the extension, so the export should keep running.